**Clicking by element or by position**

Claude can point at something on a webpage in two ways when using the browser use tool on the Claude API. It can cite an element reference such as `ref_3`, obtained earlier from `read_page` or `find`, or it can give a position in the viewport as `x` and `y`. Since either may arrive, browser-driving code that handles only one form is incomplete. Both are passed through the `target` parameter of `left_click`. The reference form of that call's `input` is:

```json
{ "target": { "type": "ref", "ref": "ref_3" } }
```